Marta maintains a Claude Code plugin for her logistics team, and her onboarding note tells every new hire to open `settings.json` and paste in the warehouse API address by hand. Half of them break the JSON.

Claude Code plugins have a manifest key for this. Marta lists the values she needs under `userConfig` in `.claude-plugin/plugin.json`, the plugin's manifest file, and users supply them through a configuration dialog instead of editing `settings.json`. In that dialog, each option's `title` is the label and its `description` is the text shown beneath it.

```json
{
  "name": "my-plugin",
  "userConfig": {
    "api_url": {
      "type": "string",
      "title": "API URL",
      "required": true,
      "description": "Base URL of your team's API"
    }
  }
}
```

A new hire sees a field labeled "API URL" with the description under it.